Printing Claude's words from a stream, without handling each streamed item's type yourself, takes a short loop in Ruby. Start the request with `anthropic.messages.stream(...)` from the Anthropic Ruby SDK, then iterate over `stream.text` and `print` what it yields. Helpers for accumulation and events specific to the SDK are exposed by the same stream object.

```ruby
stream = anthropic.messages.stream(
  max_tokens: 1024,
  messages: [{role: :user, content: "Hello, Claude"}],
  model: Anthropic::Model::CLAUDE_OPUS_5_6
)

stream.text.each do |text|
  print(text)
end
```

Here `anthropic` is a client built with `Anthropic::Client.new`.